**Q: So here's something I'm curious about. The Small Business plugin keeps a voice profile for my business, but I haven't connected my email yet. Where would it get anything about my wording from?**

From your website, if you have one. During onboarding, the smb-onboard skill in Anthropic's Small Business plugin extracts the words a business uses for its own work, and those words feed `shared/voice-profile.md` directly. The skill's website-research reference gives the reason: text on the site is real copy in the owner's own hand, and it is available even before any email has been read. The voice profile can therefore start from the owner's own phrasing at the onboarding stage.